**There's a role ending in `-verify` in my customer's EFS stack. I assumed it only drops a test file. Does it see more?**

It does. In the CloudFormation template for an Enterprise Frontier Safeguards (EFS) customer-held Amazon S3 bucket, `anthropic-efs-${RoleDigest}-verify` serves "Test setup" and later checks. Besides handling test objects under `verify/`, it can:

- List `inventory/*` and `safeguards-data/inventory/*`.
- Read the bucket's location, versioning, lifecycle, encryption, public access block, ownership controls, object lock, request payment, replication, metrics, inventory and policy settings.
- Read bucket tags (`s3:GetBucketTagging`).
- Read the Intelligent-Tiering configuration (`s3:GetIntelligentTieringConfiguration`).
- Call `kms:DescribeKey` on the KMS key that encrypts the bucket.

All of the bucket configuration grants in that list are `s3:Get…` actions, so they read settings and do not change them.